**Question:** Which file formats did Anthropic's ready-made Skills cover at launch, and where did homemade ones get uploaded?

**Answer:** The Agent Skills beta (`skills-2025-10-02`) launched on October 16, 2025 with two kinds of Skills, meaning folders of instructions, scripts, and resources that Claude loads dynamically.

- **Anthropic-managed Skills** were prebuilt for four formats: Word (.docx), Excel (.xlsx), PowerPoint (.pptx), and PDF.
- **Custom Skills** were your own, uploaded through the Skills API at the `/v1/skills` endpoints. They were meant for packaging domain expertise and organizational workflows.

Both kinds shared a prerequisite: the code execution tool had to be enabled, whether you used a prebuilt Skill or one you uploaded yourself.